Marta, a C++ developer building a telehealth app for Windows, spent an afternoon looking for constructors. She wanted an object that turns the camera on, and she could not find a class to instantiate.

The Windows Video SDK guide in the partner-built Zoom plugin (in the anthropics/knowledge-work-plugins repository) explains the design. The Zoom Video SDK uses a service locator pattern: it is a tree of singletons, and you move from the root SDK object down to the feature you need. In the guide's words, "You don't construct objects; you traverse to them."

For Marta, that means starting from the root `IZoomVideoSDK` object, asking it for the video helper, and calling the method there:

```cpp
sdk->getVideoHelper()->startVideo();
```

The same walk down the tree applies to audio, chat and screen sharing, each through its own helper.